Three needs pile up for a ski resort's PHP concierge bot: send most Claude requests as usual, answer repeated questions about lift hours from a saved response, and try again under the team's own rules in a few cases. All three can live in middleware, the Anthropic PHP SDK's way to run code around each HTTP request.

Each middleware receives `$next`, which runs the rest of the chain and sends the request. How often it is called decides the behavior. One call forwards the request. No call means the middleware returns its own response, such as a cached one. Several calls send follow-up requests, which is how a custom retry is written.

```php
public function handle(RequestInterface $request, \Closure $next): ResponseInterface
{
    // Return a cached ResponseInterface here to skip sending.
    return $next($request);
}
```